**From which directory do I rerun `keep-names.sh`, old or new? Mid-upgrade on self-hosted Claude Managed Agents with Docker Compose.**

The old one. The script records database and volume names in `.env` by reading the old containers, so bring those up first. Use a terminal that's set up the way it was for preparing the new release, go to the old Compose directory, and replace `<new-directory>` with the new Compose directory's full path:

```bash
docker compose up -d
sh "<new-directory>/keep-names.sh" && cp .env "<new-directory>/"
```

The copy overwrites the new `.env`. If the script failed or never ran on your first attempt, bring the settings file over too:

```bash
cp compose.config.yaml "<new-directory>/"
```

Without that file, the server starts on default settings and gives no warning.